During a holiday rush, a pet-boarding booking bot on Claude Sonnet 5.5 has some turns answered by a server-side fallback to Claude Sonnet 5. On those turns the earlier reasoning about kennel assignments goes unused.

Reading is not symmetric between the two. Claude Sonnet 5.5 reads `thinking` blocks (saved reasoning replayed in the history) from Claude Sonnet 5, Claude Opus 4.8, Claude Haiku 4.5, earlier models and Claude Haiku 5.5. Its own blocks are read by no other models than Claude Opus 5.5, Claude Fable 5.2, Claude Mythos 5.2, Claude Opus 5.6 and Claude Sonnet 5.6.

Claude Sonnet 5 is missing from that second list, so the Claude API drops the Claude Sonnet 5.5 blocks for that request as `model_binding_mismatch` and returns 200. Handing the turn to one of the five listed models keeps the reasoning, on every platform that offers both models.